Lena runs the product side of a museum's ticketing site. To show developers what a new checkout screen should look like, she pastes screenshots into slides and draws arrows on them. The developers then rebuild the screen from her sketches.

For front-end work like this, Claude Academy's AI-native SDLC playbook points to Claude Design, which is in beta, followed by Claude Code. The starting condition is an accepted intent.md, the file that records what was asked for. From there the order is:

1. Lena, as product owner, mocks the design up in Claude Design (beta) from intent.md.
2. She iterates on the mock.
3. She exports it to Claude Code to build.

The playbook calls front-end work the clearest example of its requirements and design play, in which Claude works from the approved intent and the product owner reviews the result.